Create RBAC Group is a Claude API endpoint that creates an RBAC (role-based access control) Group in the Claude Enterprise tenant. Any group created through the API has the source type `"direct"`. The beta reference lists the call as a POST to the organization's `rbac_groups` path.

```
POST /v1/organizations/rbac_groups
```